**Five causes of HTTP 429 on the Claude API**

Status 429, paired with `rate_limit_error`, can result from any of these:

1. The organization hit a rate limit.
2. Its usage tier's monthly spend cap was reached.
3. A spend limit on the Claude Code workspace was reached.
4. Usage rose sharply, which can trigger ramp limits even while the organization is under its rate limits.
5. The organization used up its share of time for compiling JSON output schemas, shown by the error code `schema_compilation_rate_limit_exceeded`.